A bookkeeper for a validator business sees one summary line standing in for many small transactions and wonders whether the pieces add up to the figure shown. In TRES Finance, such a summary entry is a rollup, and the Rollup Breakdown report (ROLLUP_BREAKDOWN) shows the individual transactions behind it. The tres-report-analyzer skill in the TRES Finance plugin for Claude Code includes a playbook entry for this report's raw_data tab. It tells Claude to verify that individual transaction amounts sum to the rollup total, which settles the bookkeeper's doubt. Claude is also to count original transactions versus rollup parents, give the date range of the underlying transactions, and identify the largest rollup group, the one with the most individual transactions behind a single rollup.